**`BetaSelfHostedWork`**

`BetaSelfHostedWork` is the object that the Claude API's beta Get Work Item endpoint returns. It is the work resource: a representation of one unit of work in a self-hosted environment. A successful call to `GET /v1/environments/{environment_id}/work/{work_id}` responds with this object for the item identified by `work_id` in the environment identified by `environment_id`.